**Going by the title, "The one-liner research agent" in the Claude Cookbook is just a single-line demo, right? I need something I can put in an app.**

It goes further than the title suggests. The recipe, published September 12, 2025, uses the Claude Agent SDK in Python to build three research agents, each more sophisticated than the one before:

1. A stateless agent, which handles independent research tasks with one-line queries.
2. A stateful agent with memory, which runs multi-turn investigations where later questions build on earlier findings.
3. A production module, which packages reusable research functions for integration into applications.

The third one matches your need. It lives in `research_agent/agent.py`, and its main entry point for research queries is `send_query()`.